Every interaction with AI sits between two decisions that belong to the person: choosing upfront what should be handed off, and accepting responsibility afterward for the result. Between those two points, you tell the model what you want (Description) and judge what it returns (Discernment). Claude Academy's AI Fluency for Small Businesses course treats the two bracketing decisions as the outer loop of its 4D Framework and calls it the Delegation-Diligence loop.